**Honestly, I don't care where my requests get processed. I just want my trivia app's calls to Claude Opus 5.5 on Google Cloud to go through as reliably as possible. What should I configure?**

Pick the global endpoint, the recommended choice on Claude Models on Google Cloud (Google managed) when data residency is flexible and maximum availability is the goal. It sends each request to any region with available capacity. In the Anthropic Python SDK, set the region value to `"global"`:

```python
from anthropic import AnthropicVertex

client = AnthropicVertex(project_id="MY_PROJECT_ID", region="global")
```

For cURL, the host is `aiplatform.googleapis.com`. There is a price benefit too: on Claude 4.5 and later models, Claude Opus 5.5 included, the multi-region and regional endpoint types cost 10 percent more than global.